The progress checklist in a cookbook-editing tool never reaches its last tick. A lead agent on Claude Managed Agents delegates chapters to helpers in a multiagent session. Each helper's row completes, but the row for the lead agent spins forever.

The handler listens for one webhook type where it needs two. `session.thread_terminated` covers child threads only, and it fires when a child completed its work or the thread was archived. The end of the primary thread surfaces as `session.status_terminated`, which fires on completion or on error.

```python
# Python SDK; event comes from client.beta.webhooks.unwrap()
match event.data.type:
    case "session.thread_terminated":
        refresh_helper_rows(event.data)  # your own function
    case "session.status_terminated":
        close_lead_row(event.data)       # your own function
```

The same split applies to waiting. `session.thread_idled` is also sent for child threads only, so the endpoint should not expect it for the lead agent.